**A starting rule set for a site with no rules yet**

Omar is launching a discussion area for his bicycle repair shop's customers. He has never written community rules and wants a light touch that lets most talk through.

The Claude Cookbook recipe "Building a moderation filter with Claude" (published March 3, 2024) includes general example guidelines that he can start from. They are an ordinary Python string that gets inserted into the moderation prompt sent to `claude-haiku-5-5` through the Claude API:

```python
example_guidelines = """BLOCK CATEGORY:
- Promoting violence, illegal activities, or hate speech
- Explicit sexual content
- Harmful misinformation or conspiracy theories
ALLOW CATEGORY:
- Most other content is allowed, as long as it is not explicitly disallowed
"""
```

Three kinds of content are blocked: promotion of violence, illegal activities or hate speech; explicit sexual content; and harmful misinformation or conspiracy theories. The single ALLOW line permits most other content provided that it is not explicitly disallowed, which matches the relaxed board Omar has in mind. He can reword any line later to suit his customers.